Diego's company gateway exposes its model under a custom name, `team-default`. In long sessions, Claude Code compacts the conversation earlier than he expects, and he suspects it has the model's capacity wrong.

When Claude Code doesn't recognize a model ID, such as an LLM gateway alias, it assumes a context window for that ID and compacts at that size. Diego has two variables to choose from.

`CLAUDE_CODE_DISABLE_UNKNOWN_MODEL_WINDOW_ENFORCEMENT` set to `1` skips this proactive auto-compaction for unrecognized model IDs. It requires Claude Code v2.1.223 or later:

```bash
export CLAUDE_CODE_DISABLE_UNKNOWN_MODEL_WINDOW_ENFORCEMENT=1
claude
```

The alternative is `CLAUDE_CODE_MAX_CONTEXT_TOKENS`, which can correct the assumed window instead of skipping the compaction. That route is worth considering if his gateway administrator can tell him the real context size of the model behind `team-default`.